`cache_control` and `tools` are optional fields on an `mcp_toolset`, the object that configures a remote Model Context Protocol server's tools in the Claude Messages API's MCP connector (beta). `cache_control` is an object that configures a prompt caching breakpoint for the toolset. `tools` is an array holding a pinned copy of the server's tool list; it sits inside the toolset and is distinct from the request's top-level `tools` array. Pinning needs the `mcp-client-2026-09-15` or `mcp-client-2026-11-21` beta header, and `mcp-client-2025-11-20` does not support it.